# `code-explorer` and `code-architect` Compared

Anthropic's Feature Development Plugin, found at `plugins/feature-dev` in the `claude-plugins-official` GitHub repository, builds new features through a structured 7-phase workflow started by the `/feature-dev` command. It has specialized agents for codebase exploration, for architecture design and for quality review. The first two kinds differ as follows.

| | `code-explorer` | `code-architect` |
|---|---|---|
| Phase | 2, Codebase Exploration | 4, Architecture Design |
| Number launched | 2-3, in parallel | 2-3 |
| Goal of the phase | Understand relevant existing code and patterns | Design multiple implementation approaches |
| How the agents differ | By the aspect explored | By design focus |

## Explorers divide the existing code

Each `code-explorer` agent looks at its own aspect of the codebase: similar features, architecture or UI patterns, for example. The plugin's README lists these tasks for them, with bracketed placeholders:

- "Find features similar to [feature] and trace implementation"
- "Map the architecture and abstractions for [area]"
- "Analyze current implementation of [related feature]"

An explorer's output is an analysis that names key files. Those files are then all read by Claude, which uses them to build deep understanding before giving the user a comprehensive summary of findings.

## Architects divide the design priorities

The `code-architect` agents are separated by what each design favors. The minimal changes focus seeks the smallest change with maximum reuse. The clean architecture focus aims at maintainability and elegant abstractions. The pragmatic balance focus combines speed and quality.

Phase 3, Clarifying Questions, sits between the two sets of agents, so the architects begin after the user has answered the open questions.